A long but correct answer can be lost to a limit in an eval of a Claude application, and the clipped text is easy to misread as the model deciding to stop. The risk is measurable: set the largest prompt and the largest plausible correct answer against the context window and `max_tokens` in the configuration. Any answer that does get clipped stays visible and counted, is kept out of the average as a wrong result, and carries `status: truncated`.